**Does a model's ability to read images matter for Claude Design? I assumed better vision would make it more useful.**

Nate Parrott, the Anthropic product designer who built Claude Design, agrees with that assumption. He says the range and quality of work Claude Design can do grow as models improve at vision. In his article of July 24, 2026, he pointed to Claude Opus 5, then Anthropic's latest Opus-class model, as better than previous Opus models at reading charts, diagrams and screenshots. He wrote that this made Claude Opus 5 powerful in combination with Claude Design for producing presentation-worthy decks and memos.